# Comparing Kinds of Evidence in Competitive Research

The competitive-brief skill in Anthropic's product-management plugin distinguishes between the places where a trend can be spotted and the evidence that shows whether the trend is real.

**Where trends are spotted.** Seven sources are listed: industry analyst reports (Gartner, Forrester and IDC, used for market sizing and trends), venture capital investment themes, conference themes, technology shifts such as new platforms, APIs or capabilities, regulatory changes, customer behavior changes (for example mobile-first, AI-assisted or privacy-conscious), and talent movement.

**What separates a real trend from a noisy one.** The skill uses the words "signals" and "noise" and defines them by their backing:

| Signals: trends backed by | Noise: trends backed only by |
|---|---|
| Behavioral data | Media hype |
| Growing investment | Conference buzz |
| Regulatory action | Competitor announcements without customer traction |
| Customer demand | |

Conferences appear on both sides of the comparison. Their themes are a listed place to identify trends, yet a trend supported by conference buzz alone counts as noise.

**Two kinds of evidence about individual competitors.** The skill singles these out in its tips, each for a different purpose:

| Evidence | The skill's verdict | What it shows |
|---|---|---|
| Job postings | Underrated competitive intelligence | Strategic direction, as when a competitor hires ML engineers |
| Customer reviews | "Gold" | What real users love and hate, unfiltered by marketing |